**`tool_use` blocks in the TypeScript Claude Agent SDK**

A block with `block.type === "tool_use"` records a tool call by Claude, with the tool in `block.name` and its arguments in `block.input`. These blocks are in `message.message.content` on messages where `message.type === "assistant"`. The final answer is `message.result`, available when `message.type === "result" && message.subtype === "success"`.

```typescript
for await (const message of query({ prompt, options })) {
  if (message.type === "assistant") {
    for (const block of message.message.content) {
      if (block.type === "tool_use") {
        console.log(`[tool call] ${block.name}`, block.input);
      }
    }
  } else if (message.type === "result" && message.subtype === "success") {
    console.log(message.result);
  }
}
```